**Reading the 400 `block_binding: Extra inputs are not permitted`**

A Claude API 400 that ends with `block_binding: Extra inputs are not permitted` is what comes back when a body like the one below is sent with no matching beta header:

```json
{"thinking": {"block_binding": {"prefix_mismatch_behavior": "drop_block"}}}
```

This can happen while recovering from the "bound to a different conversation" error, raised on models such as Claude Fable 5.2 after history edits, since that message suggests the `drop_block` setting. The missing piece is the beta `thinking-binding-controls-2026-08-01`, which belongs in the `anthropic-beta` header.